A market definition slide, as described in the Content Mapping Reference of the pitch-deck skill (Pitch Agent plugin, Anthropic's anthropics/financial-services repository), typically has four content areas. These are the segments included in scope, with examples or key players; the segments excluded from scope, with examples; the market definition text; and a scope rationale or justification. Its formatting principle is that the parallel included and excluded sections should use matching formatting.